**Worked example: sorting four requests with Bing Webmaster Tools by Markifact**

Suppose a site owner brings four requests to Claude with the Bing Webmaster Tools by Markifact plugin added. The plugin's marketplace listing describes "Markifact's Bing Webmaster Tools MCP", which both reports on Bing data and makes changes, along with components named getting-started and bing-webmaster. Each request maps to part of that description.

1. *"How do I pick a connection and an account?"* This is onboarding, the purpose of getting-started. Besides selecting connections and accounts, that component teaches discovering and running marketing operations and working with files, and it offers guidance on the plugin's workflow.

2. *"Show my Bing performance by page."* This is a report. The bing-webmaster component, which works in Bing Webmaster Tools through Markifact, is meant for search performance by query, page or day, as well as crawl stats and Bing keyword research. According to the listing, the MCP's reports cover clicks, impressions, positions, crawl stats and keyword research.

3. *"Submit my sitemap."* Submitting URLs and sitemaps is a listed use of bing-webmaster and a listed action of the MCP. It is a change, and the listing states that every change waits for the user's approval.

4. *"Block this URL."* Blocking and unblocking URLs also fall under bing-webmaster, and the block is held until the owner approves it.

The listing names one more pair of MCP actions that these requests did not touch: adding sites and verifying them. Its approval rule is written to cover every change.